**Reference card: the `{target}` segment of Plugins API installation settings**

An installation setting controls who can use an organization-owned plugin in a Claude Enterprise organization. The Plugins API addresses it at `/v1/organizations/plugins/{plugin_id}/installation_settings/{target}`.

| Target | `POST` | `DELETE` |
| --- | --- | --- |
| The whole organization | Sets the organization-wide value, and the plugin stops inheriting its marketplace's default | Returns the plugin to the marketplace's default |
| A group's `rbac_group_` ID | Gives the group a setting of its own | Removes it, so the group follows the organization again |

**Finding a group's ID.** Call `GET /v1/organizations/rbac_groups`, which requires the `read:rbac_groups` scope.

**Scope for changes.** Both `POST` and `DELETE` need `write:plugins` on an Enterprise Admin API key. This scope acts only on the organization in which its key was created. Where an enterprise has several linked organizations, create the key in the one that holds the plugin. Either give that key both scopes, or use it as a second key for the write steps alone.

**Python SDK.** The target is the first positional argument, followed by two keyword arguments. The string `"organization"` targets the whole organization.

```python
import anthropic

client = anthropic.Anthropic()

setting = client.organization.plugins.installation_settings.update(
    "organization",
    plugin_id="plugin_01Hq3vX8kZcN2mB7pR4tY9wL",
    installation_preference="required",
)

print(setting.plugin_id, setting.installation_preference)
```

The returned object carries `plugin_id` and `installation_preference`, which confirm what was written.

**Availability.** Claude Platform (Claude Console) organizations and organizations with HIPAA readiness enabled cannot use these endpoints.